Filling a non-fillable PDF form uses the same command whether fields.json was written in PDF coordinates (signalled by `pdf_width`/`pdf_height`) or in image coordinates (signalled by `image_width`/`image_height`). The fill script detects the coordinate system automatically and takes care of converting it. In the pdf skill of the anthropics/skills GitHub repository, that script is `fill_pdf_form_with_annotations.py`, and FORMS.md gives its usage as `python scripts/fill_pdf_form_with_annotations.py <input.pdf> fields.json <output.pdf>`.